**Will top effort force a thinking block every time?**

*My test suite asserts that each Claude API response contains a thinking block. It fails on easy prompts like unit conversions. I figure I can crank effort all the way up and the tests will pass.*

That won't make them reliable, because no effort level guarantees a thinking block. With adaptive thinking, Claude skips thinking on requests that it can answer directly, and this is the most likely reason for a response without one. A simple unit conversion is the sort of request that can qualify.

Raise effort if you find requests that really needed more reasoning than they got. For the tests, drop the assertion and make sure your code handles responses both with and without a `thinking` block.